**Q: Market sizing in Anthropic's initiating-coverage skill is only a TAM number, right?**

No, it asks for four measures. In Step 5 (Industry Analysis) of Task 1 (Company Research), the initiating-coverage skill in the equity-research plugin of Anthropic's financial-services repository tells Claude to establish:

- the total addressable market (TAM)
- the serviceable addressable market (SAM)
- the serviceable obtainable market (SOM)
- the current penetration rate

A research document that reports TAM alone covers one of those four items. SAM, SOM and the penetration rate are listed alongside it under the "Size the market" part of the step.